# Keyboard and prompt shortcuts in Claude Code: a reference with dates

Several shortcuts entered Claude Code, or changed meaning, between August and September 2025.

| Input | What it did | Version and date |
|---|---|---|
| Ctrl-b | Ran any Bash command in the background | 1.0.71, August 7, 2025 |
| alt + v (Windows) | Pasted an image from the clipboard | 1.0.93, August 26, 2025 |
| Ctrl+O | Toggled the transcript | 1.0.113, September 13, 2025 |
| `/t` in a prompt | Temporarily disabled thinking mode | 1.0.115, September 16, 2025 |
| Ctrl-R | Searched history for previous commands | 1.0.117, September 19, 2025 |

Ctrl+R needs the most care because it held two jobs within a week. Until 1.0.113 it toggled the transcript, and that release moved the toggle to Ctrl+O. Six days later, 1.0.117 assigned Ctrl-R to history search, which recalled earlier commands in the manner of bash and zsh. A guide written before September 13, 2025 that says to press Ctrl+R for the transcript describes the old binding.

Background commands served processes that keep running. Pressing Ctrl-b sent the Bash command to the background so that Claude could continue working, which suited dev servers and tailing logs.

The `/t` entry differs from the others because it was typed into the prompt text and its effect was temporary. Claude Code 2.0.0 (September 29, 2025) later added Tab to toggle thinking, and that toggle was sticky across sessions.